**The zoom tool's coordinate system**

The Claude Cookbook zoom tool, which crops and magnifies part of an image at Claude's request, takes a region as pixel coordinates (x1, y1)–(x2, y2). The origin (0, 0) is the top-left corner of the image. Values of x increase to the right, and values of y increase downward. A request from claude-fable-5, the model the notebook uses, therefore has the form `zoom(x1, y1, x2, y2)`, in absolute pixels.